# Worked Example: Judging Trigger Eval Queries

The skill-creator skill in Anthropic's claude-plugins-official repository tests a skill's description with trigger eval queries, prompts labeled as ones that should or should not cause Claude to invoke the skill. Its own examples show how it judges candidates.

**"Format this data"** is rated bad, along with "Extract text from PDF" and "Create a chart". Skill-creator rules out abstract requests and wants concrete ones that a Claude Code or Claude.ai user would actually type.

**A good query** reads:

> "ok so my boss just sent me this xlsx file (its in my downloads, called something like 'Q4 sales final FINAL v2.xlsx') and she wants me to add a column that shows the profit margin as a percentage. The revenue is in column C and costs are in column D i think"

It has backstory, a file name, specific columns and casual speech. Skill-creator also lists file paths, company names and URLs as useful details, and asks for mixed lengths and edge cases.

**"read this PDF"** may not trigger a skill even with a perfectly matching description. Skill-creator, naming no model version, says Claude consults skills only for tasks it can't easily handle alone, and basic tools cover this one. Complex, multi-step or specialized queries trigger reliably when the description matches.

**"Write a fibonacci function"**, as a negative for a PDF skill, is too easy and tests nothing. Better negatives are near-misses that share keywords or concepts but need something different, such as another tool.

The user then checks the set in a review page, editing queries, toggling should-trigger, and adding or removing entries. "Export Eval Set" downloads `~/Downloads/eval_set.json`, and the most recent copy is used if duplicates like `eval_set (1).json` exist. Skill-creator stresses this review because bad queries lead to bad descriptions.